Running `claude -p` in Claude Code (its non-interactive mode) or using the Claude Agent SDK no longer takes anything away from a subscriber's interactive allowance, as of June 15, 2026. That allowance, which the change did not alter, is kept for working interactively in Claude Code, Claude Cowork, and Claude. It is known as the Claude plan's subscription usage limits, and Agent SDK activity now falls outside it.